**Doesn't Claude do all its reasoning up front and then just run its tools one after another?**

That describes a turn without interleaved thinking. In that case, Claude thinks a single time, at the beginning of its turn, and the tool calls follow. Interleaved thinking, a Claude Platform feature that is part of adaptive thinking, gives Claude further chances to reason: it can think again after every tool result.

Take a turn with two lookups, first a product record and then a supplier record. Without interleaving, the only thinking comes before the product lookup. With interleaving, thinking can also come after the product result, before the supplier call, and once more after the supplier result, before the final answer.